**In our wiki I've been writing "system card" and "system prompt" interchangeably for Claude Fable 5. Same document, two names, right?**

They are two different documents, so the wiki needs a fix.

- **System prompt:** the prompt that Claude Fable 5 uses on claude.ai and in the Claude apps. It is published at https://platform.claude.com/docs/en/release-notes/system-prompts/overview#claude-fable-5.
- **System card:** a report of safety evaluations and deployment decisions, covering both Claude Fable 5 and Claude Mythos 5. It is published at https://www.anthropic.com/claude-fable-5-mythos-5-system-card.

Link the first when someone asks what instructions Claude Fable 5 runs with in the apps. Link the second when the question is how the model was evaluated for safety or what was decided about deploying it.